The `update` skill in Anthropic's productivity plugin (anthropics/knowledge-work-plugins) closes with notes on how it should run. One reads "Never auto-add tasks or memories without user confirmation". Links to external sources are preserved when available. The skill describes itself as safe to run frequently, because it only updates when there is new information. Its `--comprehensive` mode always runs interactively.